Before any research text goes into the final equity research report, a Word skeleton is built: a new document with professional fonts, headers and footers, a Page 1 for the Investment Summary (written last, after all analysis is done), and a placeholder for the Table of Contents. The deliverable must be a real DOCX file rather than markdown. In the initiating-coverage skill from Anthropic's financial-services repository, this setup is Phase A of Step 6 in Task 5, Report Assembly.